Hand-written retry logic on Claude Platform has one extra job if it is to keep caching costs down. After a model declines a request, the code should take the token from that refusal and include it when sending the request to the second model. Doing so gets the part of the conversation that was already cached billed at the cache read price. This step redeems what is called fallback credit. Applications that use server-side fallback or client-side fallback receive the credit without handling the token themselves.